Two mistakes are possible when a Java project starts using Claude through a cloud platform: swapping out the base dependency, and letting the version numbers differ. With the Anthropic Java SDK, the correct setup adds the platform's artifact as an extra dependency and pins it to the same version as the base. For Vertex, that means `anthropic-java-vertex` alongside `anthropic-java`.

```groovy
implementation("com.anthropic:anthropic-java:3.24.0")
implementation("com.anthropic:anthropic-java-vertex:3.24.0")
```